A founder who recently linked her accounting software to her crypto ledger wants to know how the matching tool decides that the link is usable.

In Step 1, the `tres-invoice-bill-matching` skill of the TRES Finance plugin for Claude Code runs this GraphQL query:

```graphql
query { integration(first: 50) { results { id integratedApp isErp connectionStatus companyName } } }
```

It keeps only results where `isErp == true` and `connectionStatus == "ACTIVE"`. The first condition selects ERPs, meaning accounting systems such as Xero, QuickBooks Online or NetSuite, and the second selects active connections. Rows with an empty `integratedApp` are ignored, because the API occasionally returns a null row. If the founder's connection meets both conditions and has a value in `integratedApp`, it counts as a connected ERP for matching invoices and bills.